**What follows `rejected` status for an MCP SEP**

`rejected` is the status of a Model Context Protocol (MCP) Specification Enhancement Proposal (SEP) that more than half of the Core Maintainers voted against. The SEP does not move forward in its current form, but two routes stay open. It may be revised against the recorded feedback and resubmitted for review, or it may be answered with a competing SEP. The sponsor records the decision and rationale on the SEP's pull request and in the SEP review queue.